Five to ten members is what the html-plan skill asks a data shape to show: only the ones that matter, followed by a comment such as `// … 14 more` that stands for the rest. Any note about a member is kept to a single clause and written in the comment syntax of the language the shape is stated in. This guidance applies to the `doc-schema` block of html-plan, which is published in Anthropic's claude-plugins-community repository.